An operations director at a large drug company has to brief her board on whether an AI assistant can spread beyond a single pilot team. She wants an example of a pharmaceutical company where staff in very different departments use one tool every day.

Sanofi gives such an example on Anthropic's Claude for Life Science Teams page. Its internal assistant, Concierge, is powered by Claude, and Sanofi says roughly 60,000 employees use it every day. That use covers every business unit, from R&D to HR to engineering. Sanofi also says that Claude's models have consistently proven to be the best for its highest-value work, and that "adoption has grown faster than anything we've ever deployed." In her briefing the director can present the figure of about 60,000 daily users and both judgments as Sanofi's own account.